When a tabletop campaign ends, a game-master companion app removes everything its agent remembered about that campaign. The cleanup code waits for one notification per remembered item before clearing its own rows, and those notifications never come.

In Claude Managed Agents (beta on the Claude API and Claude Platform on AWS, header `managed-agents-2026-04-01`), deleting a memory store cascades to its memories and memory versions without emitting per-memory webhook events. One `memory_store.deleted` event is the whole signal. Subscribe the endpoint to that type, and clear every row tied to the store when the event arrives.

Webhook handlers normally fetch the resource named in `data.id`, because events carry only a type and an ID. Skip that step here. No object is left to fetch after a deletion, so treat the event itself as final.